**Which call returns a session's metadata at launch time?**

*I've got a spawn script starting containers for self-hosted Claude Managed Agents sessions. It knows which session was just claimed. How does it get at the key-value info I attached when I created that session?*

Retrieve the session itself:

```
GET /v1/sessions/{session_id}
```

Fill in `{session_id}` with the session ID from the claimed work item, then read the `metadata` field of the result (`Metadata` in the C# and Go SDKs). The same request works from a handler run by `ant beta:worker poll --on-work`.

You make this call because the work item, the unit the `ant` CLI claims from the environment's queue, has the ID but no metadata. Once your script has the references, it can stage the files into the working directory. Managed Agents is in beta, under the header `managed-agents-2026-04-01`.